The Claude Agent SDK article that Anthropic published on September 29, 2025 pairs agent failures with remedies to consider. If the agent misunderstands the task, it might be missing key information, so the developer can ask whether altering the structure of search APIs would make that information easier to find. If it fails at a task repeatedly, a formal rule in tool calls might identify and fix the failure. If it can't fix its errors, more useful or creative tools might let it approach the problem differently.